**Giving an srt session a directory under the Windows temp folder**

Sandbox sessions need a place to stage their own directories, and Anthropic Sandbox Runtime (srt) needs one for its trust bundle. Both use the temporary directory, so srt's Windows (alpha) profile read grant writes no deny on it. Every program the user runs also drops files there, which is why the grant makes none of its contents readable. A subdirectory can be opened per session through `filesystem.allowRead` or `allowWrite`, while a request for the whole folder or any parent is refused because it would cover everything inside. This handling applies to `%LOCALAPPDATA%\Temp`.